Some logic flaws, injection bugs, and resource exhaustion problems appear only in context, while an application is actually running, so examining static code alone does not reveal them. That is the reasoning a Claude Marketplace vendor gives for having Mythos hunt for vulnerabilities against a running copy of the application. The harness that works this way belongs to Chainguard, which says it surfaces these runtime bugs.